The Account Intelligence Agent, a breakout in Anthropic's agent-sdk-workshop repository, is built around one idea: an account can look healthy on the dashboard and still be in trouble. The exercise has participants build an agent that briefs an account executive before a renewal call, and it treats good account intelligence as the work of surfacing the trouble signals behind a healthy appearance.